**What should a well-formed `@beta_tool` function look like, especially with optional arguments?**

In the Anthropic Python SDK, `@beta_tool` turns a function into a tool for the beta tool runner, which runs Claude's tool-use loop. The idiomatic form type-hints every parameter, gives optional ones a `None` default, includes a docstring with a summary line plus an `Args:` entry per parameter, and returns a string, for instance from `json.dumps`:

```python
import json
from anthropic import beta_tool

@beta_tool
def create_calendar_event(
    title: str,
    start: str,
    end: str,
    attendees: list[str] | None = None,
    recurrence: dict | None = None,
) -> str:
    """Create a calendar event with attendees and optional recurrence.

    Args:
        title: Event title.
        start: Start time in ISO 8601 format.
        end: End time in ISO 8601 format.
        attendees: Email addresses to invite.
        recurrence: Dict with 'frequency' (daily, weekly, monthly) and 'count'.
    """
    return json.dumps({"event_id": "evt_123", "status": "created", "title": title})
```